The AWS credential chain of an SDK client for Claude in Amazon Bedrock (`bedrock-mantle`) includes the environment variables `AWS_ACCESS_KEY_ID`, `AWS_SECRET_ACCESS_KEY`, and `AWS_SESSION_TOKEN`. It ranks last among three places where credentials can come from. Credentials passed at client creation come first. If none were passed, a bearer token (Amazon Bedrock API key) in `AWS_BEARER_TOKEN_BEDROCK` takes priority over the chain. The Java SDK reads environment variables only when `BedrockMantleBackend.fromEnv()` is called.